**The five values every TRES rollup rule needs**

Before TRES Finance can roll up a group of sub-transactions, the rule must state five things. Which wallet is involved goes in `internalAccountId`, an integer. The asset key goes in `assetId`, and the enum `platform` names the platform. Direction is given by `balanceFactor`, either INFLOW or OUTFLOW. Fee handling is set by `fees`, one of INCLUDE, EXCLUDE or ONLY.

```json
"rule": {
  "internalAccountId": 123,
  "assetId": "base_native",
  "platform": "BASE",
  "balanceFactor": "INFLOW",
  "fees": "INCLUDE"
}
```

These are the required fields of the RollupRule object, as documented in the tres-rollup-rules skill for Claude Code.